The Claude API Fundamentals course is the starting point that the Claude Cookbooks README recommends to developers who are new to working with the Claude API, so that they get a solid foundation. It lives in the `anthropic_api_fundamentals` folder of the anthropics/courses GitHub repository, at https://github.com/anthropics/courses/tree/master/anthropic_api_fundamentals, which is a different repository from anthropics/claude-cookbooks.